*Experienced Java dev here. I habitually wire up TLS by hand on every HTTP client. What are the hooks in the Anthropic Java SDK?*

The client builder has three HTTPS/SSL methods, each taking an object that you provide:

```java
import com.anthropic.client.AnthropicClient;
import com.anthropic.client.okhttp.AnthropicOkHttpClient;

AnthropicClient client = AnthropicOkHttpClient.builder()
    .fromEnv()
    .sslSocketFactory(yourSSLSocketFactory)
    .trustManager(yourTrustManager)
    .hostnameVerifier(yourHostnameVerifier)
    .build();
```

Habit alone is a poor reason to use them, though. Most applications should not call `sslSocketFactory()`, `trustManager()` or `hostnameVerifier()` and should run on the system defaults. Those defaults include special optimizations, and modifying the implementations can lose them.